# Test plan for an eligibility-matching tool

A platform may match its end customers against Anthropic's zero data retention (ZDR) eligibility list, obtained through the Claude API, with its own tool or with the account team's matching script. The tool runs on the platform's systems, so Anthropic receives no end-customer names for the check. Build fixtures from invented companies: the real list is confidential, serves only for checking eligibility, and is shared only with staff who need it for that.

**Parsing**

| Input | Expected behavior |
| --- | --- |
| Header row `legal_name`, `domains` | Read as column names |
| Several domains joined by semicolons | Split and compared one by one |
| Company with no domains | Accepted, compared by name |

**Matching**

| Case | Expected result |
| --- | --- |
| Domain hit, listed name is the company with the agreement | Eligible |
| Domain hit, listed name is another company | Not eligible through the list |
| Name hit only | Eligible after verifying it is the contracting company |
| No hit | Not eligible through the list; apply any criteria Anthropic approved in writing |
| Personal domain such as `gmail.com` | Ignored; primary domain used |
| Subsidiary or government agency of a listed parent | Checked on its own, unless Anthropic confirms coverage in writing |

**Records**

- Every result stores the version's `elst_` ID, the date and the outcome. Marking an eligible end customer needs that ID.
- A new version, which is again one complete CSV, triggers a recheck of earlier non-matches.
- The tool reports a match without claiming ZDR is on. That takes marking the end customer and separating their traffic, with no step for the end customer.